**Architecture decision record: workspace selection in a Rust operations daemon**

*Status.* Accepted.

*Context.* The daemon uses Anthropic's Rust SDK, currently in beta, for two jobs: sending Messages requests to Claude and calling the Admin API. Its key for Messages requests isn't scoped to one workspace, so the workspace has to be stated.

*Options.* The SDK provides two mechanisms.

1. Per request, by calling `.workspace_id("wrkspc_...")` on the params every time.
2. Per client, by setting a default header at construction:

```rust
let client = anthropic::ClientBuilder::from_env()
    .default_header("anthropic-workspace-id", id)
    .build()?;
```

*Decision.* We chose option 1. The second is shorter at each call site, but the Admin API refuses `anthropic-workspace-id`, and a client default would attach that header to admin calls made with the same client.

*Consequences.*

- Clients are built without the header, through `Client::from_env()?`, or through `Client::new(key)` where a key is supplied explicitly. Tasks clone a client that was built once; they do not construct their own.
- The code that builds Messages params is responsible for setting `.workspace_id(...)` on each request.
- Admin API support sits behind a Cargo feature, so the manifest is updated with `cargo add anthropic --features admin`.
- The daemon's reports must cover complete listings. Awaiting `list()` directly would yield just one page, so report code calls `.auto_pager()` where `.await` would go and reads items in a loop on `try_next().await?` while the SDK fetches the remaining pages.